The spend by project or tag page, found under **Organization settings** in claude.ai, offers **Export CSV**, which supplies IDs for the beta project tag endpoints. Using it takes a role that can view spend by project. The file covers classic projects and projects in the new projects experience alike, limited to those with spend in the chosen period, which reaches back at most 30 days. With the data grouped by project, each ID appears in the **Project ID** column.